Across 20 counties of central and eastern Ohio, more than 500 partner agencies and programs work with a single regional food bank, the largest in the state. That nonprofit is Mid-Ohio Food Collective. Anthropic profiled it in a customer case study titled "Mid-Ohio Food Collective rebuilds the software behind 2,500 food pantries with Claude," which lists its industry as nonprofit, its size as large and its location as North America.